A market-research firm sketches a survey-analysis agent on `claude-opus-5`. The whiteboard lists a clustering tool that runs in the background while Claude talks, batch processing for the big jobs, compaction on demand for long sessions, the `thread` field, and server-side fallback.

The background tool means async tools on the Messages API: a custom tool call gets a `tool_result` with `status: "running"` now and its outcome later. The other items fall into two groups.

| Combination with async tools | Features |
| --- | --- |
| Not available | Batch processing, compaction on demand |
| Has limits | The `thread` field, server tools, the MCP connector, programmatic tool calling, server-side fallback |

The batch jobs and any session that uses compaction on demand must answer clustering calls with ordinary results. The `thread` field and server-side fallback aren't ruled out, but the team should read the limits for each one before designing around them.